Every night, an online furniture marketplace rewrites descriptions for tens of thousands of newly imported listings. The engineer's script loops over the listings and calls Claude once per item at `POST /v1/messages`. Nobody is waiting on any single answer, yet the bill keeps growing.

On the Claude API, work of this shape suits the Message Batches API. It processes large volumes of Messages requests asynchronously, meaning the results are not returned as an immediate reply to each request, and it does so with a 50 percent cost reduction. Since the listings need no instant response, the marketplace can accept asynchronous processing and pay half the cost.

To switch, the engineer submits the Messages requests to `POST /v1/messages/batches` at `https://api.anthropic.com` in place of sending them one at a time.